**Q: When Claude investigates a security alert at Anthropic, can anyone check its work afterward?**

Yes, through transcripts. Every investigation in CLUE (Claude Looks Up Evidence), the detection and response platform built by Anthropic's Detection Platform Engineering team, produces one. According to Anthropic, each investigation can be audited for exactly what Claude examined and how it reached its conclusions. The transcripts help with a problem the team described as open: accuracy is harder to quantify than speed. At the time of Anthropic's article on CLUE, the team was reviewing the dispositions CLUE assigned to alerts and tracking disagreements, while still building feedback loops to compare what Claude catches with what analysts catch.